YUV conversion is the step in the Zoom Video SDK's Raw Data Pipe where a Windows app turns the YUV420 frames it receives into RGB before drawing them. The Windows Video SDK guide in the partner-built Zoom plugin (Anthropic's knowledge-work-plugins repository) estimates it at about 5-10 ms per frame at 720p and says to expect some frame drops at high resolutions. It advises considering pre-allocated buffers and moving the conversion off the UI thread.